**Tool names for getting and updating Asana work from Claude**

Searching, creating, updating and tracking Asana tasks, projects and goals from Claude is the stated job of one Claude marketplace connector, and several of its tool names refer to projects and tasks. On the project side, the page shows `get_project` and `get_projects`. The task side has `get_task`, `get_tasks` and `update_task`. These five tools are listed under the Asana connector on claude.com.